Mei builds a travel-planning agent on the Claude API. Its context swells from every direction: long customer messages, long replies, and some flight lookups. Trimming the lookup results alone barely helps, since most of the bulk is conversation.

Compaction (`compact_20260112`, beta header `compact-2026-01-12`) covers her case because it is a whole-transcript operation. User messages, assistant messages, tool calls, tool results and even earlier compaction blocks are all flattened into one summary, from which the conversation continues. It therefore handles all context growth, not just tool results.

The cost is that compaction is lossy by design. Overly aggressive compaction can lose subtle but critical context whose importance becomes apparent only later. A customer's passing remark about hating early departures might look minor at summary time and matter twenty turns afterward, so Mei should weigh what the summary keeps against what it discards.